A birdwatching app produces regional field guides, and its agent currently works through every habitat in sequence until its context is crowded with reading. The developer wants the habitats covered side by side without writing a dispatcher.

Claude Managed Agents (beta) does this with a multiagent session where the agent delegates to copies of itself. The setting lives on the agent, in the `multiagent` argument of `client.beta.agents.create` in the Python SDK:

```python
agent = client.beta.agents.create(
    name="Field guide writer",
    model="claude-opus-5-6",
    system="Delegate each habitat to a copy of yourself, then verify and combine the reports. When a guide needs dozens of sources read, start a workflow run.",
    multiagent={"type": "multiagent_20261001",
                "subagents": {"type": "enabled", "predefined_agents": [{"type": "self"}]},
                "workflows": {"type": "enabled"}},
)
```

`predefined_agents` holds the roster, here only `{"type": "self"}`. The coordinator receives delegation tools automatically and chooses when to use them. The SDK adds the `managed-agents-2026-04-01` beta header itself, and multiagent requires no other header.